Organization webhooks are a Claude API feature in beta, with the beta header `webhooks-2026-10-07`. You register a URL, called an endpoint, and Anthropic sends it events about your organization. The events concern customer-managed encryption keys, customer-owned storage, and user profiles, although delivery of the two user profile events isn't live. The Admin API manages endpoints under `/v1/organizations/webhooks`. The Claude Console also manages them, but only for some event types.